The Layerz: Financial Models plugin, listed in the Claude marketplace, comes with five skills. They are first session, business plan, monthly close, scenarios and cash, and review and fix. All five sit on top of the hosted Layerz MCP server. The plugin is meant for an agent that builds and keeps budgets, forecasts, business plans and cash flow plans as live financial models.